Months ago, someone at a podcast show-notes service set up a Claude workspace by hand. Now the rest of the infrastructure lives in Terraform, and the team wants that same workspace tracked there without building a second one.

The Anthropic Terraform provider (`anthropics/anthropic`) handles this through an `import` block. Its `to` argument gives the address the resource will have in the configuration, and its `id` argument gives the existing object's import ID:

```hcl
import {
  to = anthropic_workspace.research
  id = "wrkspc_01AbCdEf23GhIj"
}
```

To learn which import ID a resource type expects, open that resource's reference page for the provider on the Terraform Registry. The approach works beyond workspaces: any resource listed on the "How the Terraform provider behaves" page can be imported. After adding the block, generate the resource block with `terraform plan -generate-config-out=generated.tf`.